At an urgent care front office, a biller holds two notes. One patient came only to have stitches taken out. The other came about a specific problem, and a colleague had added a wellness-exam code to that draft claim. The `icd10-cm-skill` in Anthropic's Claude for Healthcare plugin settles both cases for outpatient coding. When the visit itself is for aftercare, screening or follow-up, the Z-code is the first-listed diagnosis, meaning the code for the reason for the visit. Its examples are orthopedic aftercare or hardware removal (Z47.x), suture removal (Z48.02) and a scheduled wellness exam (Z00.0x). The first claim therefore leads with Z48.02. On the second, the Z00.0x code comes off, because the skill says wellness-exam codes belong only when the encounter is an actual scheduled physical and stay off a problem-focused visit.